**Four mistaken beliefs about upgrade security in self-hosted Claude Managed Agents**

*"Installing the new release neutralizes old leaks."* A secret exposed by an earlier release keeps working until you replace it. Three cases can be fixed ahead of the upgrade: an environment key passed to `cma-server-admin` where an ID belonged, the server API key in an environment variable of your own worker, and workers of your own that use the `srt` sandboxing script.

*"Every secret should therefore be replaced as early as possible."* The egress gateway is an exception. Sandbox code could read `environment_variable` credentials whose value contains `%25` or ends in `%2`, and their replacements would be exposed too unless every egress gateway has been upgraded first.

*"Rotating a leaked encryption key closes the matter."* Anyone who holds the earlier key and an old backup can still sign workers' tokens. Right after the upgrade's database backup, make sure that every server has stopped and run this statement:

```sql
DELETE FROM store_config WHERE key = 'worker_token_key';
```

The new release creates another signing key at startup. On Docker Compose, stop the server from the old directory with `docker compose stop cma-server` (`cma-onprem` on 0.15.0 or earlier).

*"If the new release starts, the configuration is safe."* Some startup checks are strict. Coming from 0.17.0 or earlier, the server won't start with the publicly known sample key `<pick-a-strong-server-api-key>`, which you replace on the running release while no session is running; clients that keep sending it get `401` after the restart. The check on shared issuers is partial. Google and GitHub Actions use one `issuer_url` for all customers, so outsiders can get valid tokens and only your `roles` entries exclude them. The new release rejects some unsafe entries and misses others, so bring the issuer entry in line with the rules for providers that other organizations share.